A beekeeping supply shop runs a hive-health Q&A assistant. Its developer adds a new machine account for the nightly deploy job and assumes that creating the account was enough to let the job work.

On Claude Platform that account is a service account, declared as `anthropic_service_account` in the Anthropic Terraform provider for the Claude API. It is purely an identity and has no permissions by itself. Two other things decide what it can do. The first is its workspace memberships, added with `anthropic_workspace_service_account`. The second is the set of federation rules that target it, declared as `anthropic_federation_rule`. A federation rule lets an outside workload, such as a GitHub Actions run, trade its identity token for an access token that acts as the account. The developer therefore adds a membership in the assistant's workspace and a rule that targets the account.